A platform engineer picked her company's standard AI coding settings months ago and has not touched them since. New models have been released, and she wonders whether the choice should stay fixed and what balances output quality against spending.

At Doctolib, the default is not permanent. According to Anthropic's case study, the healthcare company's team revisits its default Claude Code configuration as new models arrive. At the time of the case study, Doctolib Staff Engineer Nicolas Klarman named the setup he rated best: "The Opus plan mode currently brings the best setup possible between quality of results and cost optimization." Two limits apply to that statement. It is Klarman's assessment from his work at Doctolib, and the word "currently" ties it to that moment, which fits a team that reconsiders its default when new models are released.